Whatever email address signed up first is what a permit-tracking app stores as each client's domain, so several clients show `gmail.com`. The app also files a city's separate agencies under one parent record. Now its developer must compare these clients with Anthropic's CSV of qualifying companies.

That CSV is the zero data retention (ZDR) eligibility list, and both shortcuts break its matching rules. Matching uses each company's primary domain, and personal email domains such as `gmail.com` are ignored. The developer needs the real primary domain and legal name for each end customer, meaning each client of the app.

The grouped records have to be split as well. Each legal entity is checked separately, including subsidiaries and government agencies. A match on a parent doesn't cover related entities unless Anthropic confirms it in writing.